A non-lawyer who does not know what `[verify]` means may read a tagged "effective February 1, 2026" as a settled date. To prevent that, uncertain deadlines, phase-ins, thresholds and dates become phrases such as "threshold: confirm with counsel" and move to a final list titled "Things I'm not certain about — ask your attorney to confirm before relying on this:". Each entry gives what was said, what is uncertain and why it matters to the gap. This applies only when `## Who's using this` sets Role to Non-lawyer; lawyers still see inline tags. It is a rule of `reg-gap-analysis` in Anthropic's claude-for-legal AI Governance plugin.